**Q: My dashboard has two empty panels: one for what Claude Code changed and which tools got used, and one for org-wide tokens and spend. I'd assumed the usage API would fill both. We're on the Claude Platform.**

A: Each panel needs a different API. For code changes and tool usage, use the Claude Code Analytics API with a Console Admin API key (`sk-ant-admin01-...`), which an organization admin creates in the Claude Console. It gives daily numbers for each user, such as lines of code, commits, pull requests, and tool acceptance.

For the tokens-and-spend panel, use the Usage and Cost Analytics API, which tracks your organization's token usage and costs. The Claude Code Analytics API does include estimated cost by model, but that figure belongs to its Claude Code metrics.